Kenji's agents kept rereading notes they had already handled, and when several notes arrived together they were pasted into one blob with no sign of who wrote what. He automates report assembly for an accounting team.

Two methods of the `Hub`, the shared message store in the Claude Cookbook's async multi-agent orchestration recipe (Python SDK with asyncio), address both problems. `drain(name)` empties an agent's inbox, replaces its `asyncio.Event` with a fresh one, and returns the structured messages:

```python
def drain(self, name: str) -> list[dict]:
    msgs, self.inbox[name] = self.inbox[name], []
    self.event[name] = asyncio.Event()
    return msgs
```

`render(msgs)` then turns those messages into text for appending to a tool result, with each sender labelled:

```
[Messages received while you were working:]
<agent-message from="helper1">
Section two is ready.
</agent-message>
```

An empty list renders as an empty string. With these two calls, Kenji's agents receive each note once, with its author attached.